A market researcher relies on Claude opening competitor websites beside her work in Cowork. One afternoon Claude no longer opens those pages there, and she starts pasting page text in by hand.

The feature she was using is Cowork's in-app browser, which lets Claude open and use websites in a browser pane during members' Cowork sessions. It can be enabled or disabled for the whole organization. Once it is disabled, Claude can no longer open or use websites in that pane.

Her administrator can look for the change in the Claude Compliance API. Turning the browser on is recorded as `org_cowork_browser_pane_enabled`, and turning it off as `org_cowork_browser_pane_disabled`. Filtering the activities endpoint with `activity_types[]` finds it:

```http
GET /v1/compliance/activities?activity_types[]=org_cowork_browser_pane_disabled
```